Content held in a string can be uploaded to the Claude API under a name and content type of your choosing, and so can a file opened from disk. In the Anthropic Go SDK, wrap the reader with the `anthropic.File()` helper and put the result in the `File` field of `anthropic.FileUploadParams`. This upload builds its reader with `strings.NewReader` and prints the ID from the returned metadata:

```go
fileMetadata, err := client.Files.Upload(context.TODO(), anthropic.FileUploadParams{
	File: anthropic.File(strings.NewReader("my file contents"), "custom-name.json", "application/json"),
})
if err != nil {
	panic(err)
}
fmt.Println(fileMetadata.ID)
```